Ingrid maintains a Model Context Protocol (MCP) server for a furniture retailer's ordering tool. She wants a client to open a working context, make several calls inside it and close it afterwards. Having heard that the stateless redesign of MCP had calls for this, she searches for `sessions/create` and `sessions/delete`.

Those two RPCs were only in the original draft of SEP-2575, "Make MCP Stateless" (created 2025-06-18, status Final), where they managed the lifecycle of a logical session. Session management was then moved to a separate proposal, SEP-2567, which proposes removing sessions entirely and replacing them with explicit state handles. That direction matches the MCP Core Maintainers' sessions-vs-sessionless decision.

Ingrid should therefore read SEP-2567 and not build on the dropped RPCs. SEP-2575 is kept as a historical record, so the current MCP specification and its changelog hold the authoritative requirements.